A junior DevOps hire spots a 12-digit number in the middle of an automation file. It is the cloud account of whoever wrote the project, and he asks how to supply his own team's number without typing it into the same spot.

The file is `agent-builder.yml` in Anthropic's archived riv2025-long-horizon-coding-agent-demo. The literal AWS account number sits in the `--agent-arn` flag of the `invoke_agent.py` call, and LEARNINGS.md marks it "[must fix]" because it breaks the workflow for any new deployment.

LEARNINGS.md offers two ways to provide the number. One is to add `AWS_ACCOUNT_ID` as a GitHub Actions repository variable. The other is to derive it at runtime with the AWS CLI:

```bash
AWS_ACCOUNT_ID=$(aws sts get-caller-identity --query Account --output text)
```

The replacement ARN shown in LEARNINGS.md then refers to the account as `${AWS_ACCOUNT_ID}` in place of the literal number.